The `state` parameter in Sign in with Claude (beta) ties a callback to the request that started it, but a matching value doesn't reveal who approved the sign-in. That limit matters when an app, such as a desktop or CLI tool, waits for the result. Don't take the callback on your back end and relay the outcome to the app, for instance through polling. With that design, anyone could begin a sign-in, send the link to another person, and be signed in as them after they approve. Complete the sign-in on the device where it began.